**I need my stdio MCP servers running in the worktree, not the main checkout. Which Claude Desktop setting does that?**

Use the terminal for this. Start the Claude Code session with the CLI flag:

```
claude --worktree
```

The **Worktree** option in Claude Desktop's Code tab does isolate the session in its own Git copy of the project, but stdio MCP servers defined in `.mcp.json`, `~/.claude.json`, or plugins generally start in the main checkout under that option. Only some Desktop sessions, such as an SSH session opened on a repository subfolder, launch them in the worktree. Starting from the terminal with `claude --worktree` is the way to run the servers in a worktree.